Amara, who volunteers as webmaster for a community choir, loaded Zoom's web library from a hosted link and then copied some example code for placing a meeting in a page. The browser stops with a message that an object she called does not exist:

```
ZoomMtgEmbedded is undefined
```

The Zoom Meeting SDK troubleshooting guide, part of the partner-built Zoom plugin in Anthropic's `knowledge-work-plugins` repository, explains the mismatch. The error comes from loading the SDK through the CDN, the hosted delivery route, while calling the API of Component View, one of the web SDK's two views alongside Client View. The CDN provides `ZoomMtg`. To get `ZoomMtgEmbedded`, the guide says to use npm, the package manager.

Since the code Amara copied depends on `ZoomMtgEmbedded`, she brings the Meeting SDK into the choir's site through npm and stops relying on the CDN link.